To get repositories cloned and the egress gateway (if the server has one) configured before a self-hosted Claude Managed Agents worker begins a session, a custom image has two routes. One is to run the release archive's `kubernetes/sandbox/worker.sh`, which starts the worker behind both helper scripts with no extra step. Any image that doesn't use that script must prefix the worker's command itself, in this form:

```bash
cma-with-egress cma-with-repositories ant beta:worker run ...
```